Finance asks the developer of a wedding-seating optimizer how much extra to set aside for leaving Claude Fable 5.1. He expects the newer model to carry a premium.

The per-token prices on Claude Platform actually fall. All figures are USD per million tokens:

| Models | Input | Output |
| --- | --- | --- |
| Claude Fable 5.1, Claude Mythos 5.1 | $10 | $50 |
| Claude Fable 5.2, Claude Mythos 5.2 | $8 | $40 |

Suppose a month uses 100 million input tokens and 20 million output tokens at these base rates. Claude Fable 5.1 costs $1,000 plus $1,000, or $2,000. The same token counts on Claude Fable 5.2 cost $800 plus $800, or $1,600.

Claude Fable 5.2 and Claude Mythos 5.2 are priced identically, so the same reduction applies to a verified organization moving from Claude Mythos 5.1 to Claude Mythos 5.2.